**Q:** Did anyone at Sourcegraph explain why they went with Claude for chat in Cody?

**A:** Beyang Liu, Sourcegraph's Chief Technology Officer and cofounder, did so in Anthropic's case study on Sourcegraph's use of the Claude 3 models. "We've decided to use Claude as our default chat model in Cody," he said of the company's AI coding assistant. His reason: "It's fantastic at incorporating the context we provide into accurate answers about a user's private codebase and writing code that fits within the context of your code." Liu added that the Claude 3 family, from Opus to Haiku, provided "several great points along the frontier of speed and intelligence that power multiple Cody features."